**Retrospective: a Claude API agent eval with broken generated cases**

This illustrative retrospective follows a team whose agent, built on the Claude API, repairs broken dependency upgrades. A generation pipeline (a script that produces cases from templates) created the eval's cases, and a grader compared each repair with a gold answer, the reference treated as correct.

**What the team saw.** All variants scored close to 0% on one group of cases. The first reading was that the group was too hard. Scores of about 0% across every variant more often come from a bug in the case or the grader than from an impossible task, so the team read the cases before accepting that conclusion.

**First finding.** The gold answers named library versions, and nobody could say when they had last been verified. Library versions are live facts, like prices, dates and API responses, and they go stale. Repairs that were correct at run time had been marked wrong against an outdated key.

**Second finding.** In a different group, the template pasted the failing test name and the offending file into the prompt. A diagnose-or-fix case that hands over the log line, test name or file measures whether the model can read a hint, not whether it can find one. The prompt should carry only the symptom that a user would plausibly report, leaving the agent to fetch the rest.

**The rejected fix.** One engineer proposed editing or filtering out the bad items by hand. Defects in generated cases are symptoms of something upstream, and patching single items leaves siblings of the same bug in the set.

**The adopted fix.** The team re-verified the versions that the generator used, removed the hints from its template, and regenerated the case set.